An internal engineering bot has accumulated hundreds of tools, plus everything a GitHub MCP server exposes. A typical request uses two or three, but all the definitions travel with every Claude API call, along with text the task doesn't need.

Two Claude Platform levers address this. Input trimming removes unneeded input and context tokens; in Anthropic's tests it took a further 21% to 26% off a small triage agent's bill, with neutral latency.

Tool search handles the oversized tool list by letting tool definitions be deferred. Anthropic measured a 45% saving with 500 tool definitions attached, and a 20% saving from deferring a GitHub MCP server's toolset. Latency was neutral, and there is no quality cost for tools the task never needs. For this bot, the developer trims the prompt first, then uses tool search and defers the GitHub toolset.